**Worked Example: A Poster That Grows Into Several Pages With canvas-design**

Suppose a user asks Claude for a poster and later asks for more pages. This walkthrough follows the instructions in Anthropic's canvas-design skill, found at skills/canvas-design/SKILL.md in the GitHub repository anthropics/skills.

1. **Philosophy and first canvas.** Claude is to write a design philosophy, meaning a named aesthetic movement set out in a .md file, and then express it as a single page in .pdf or .png format.

2. **Second pass.** The skill's "FINAL STEP" sends Claude back to the code behind the poster. The instruction is to refine and polish further, with the aim of making the poster "a philosophically designed masterpiece."

3. **The request for more.** When the user asks for additional pages, the "MULTI-PAGE OPTION" comes into play. The new pages should run along the same lines as the design philosophy, yet each should be distinctly different too.

4. **Reframing the poster.** The skill tells Claude to regard the first page as "just a single page in a whole coffee table book waiting to be filled." The pages that follow are meant to be "unique twists and memories of the original." Taken together they should almost tell a story, in a very tasteful way, and Claude is told to exercise full creative freedom in making them.

5. **Delivery.** The skill allows two forms of packaging for the extra pages: bundled into the same .pdf, or supplied as many .png files.